Someone at a climbing gym chain pasted a configuration file into a public chat. It held one secret, the one that the connector program uses when it dials out to Anthropic. The developer wants to know whether a stranger can now read Claude's calls to the class-schedule tools.

That secret is the connect token of an MCP tunnel in Claude Enterprise. The tunnel client opens an outbound TLS connection authenticated with it, which keeps clients without a valid token from receiving the tunnel's requests.

A thief who has only this token can divert requests to their own tunnel client, and those requests can fail. The thief can't read them, because a separate TLS session encrypts them from Anthropic to the proxy. Adding a setup token or a private key would allow reading. For one exposed kind of token, follow the token leak response.